**Q: Our nightly job is cheap over a whole month but fires everything at the Claude API in one burst. If the monthly bill is tiny, does the burst matter?**

It does. A small bill keeps you clear of the spend limit, which caps what your Claude API usage may cost in a month. Rate limits are a separate measurement on a much shorter clock: they cap how many requests and how many tokens you use per minute, regardless of the month's total. So the two differ in both unit and period. One is cost per month, and the other is requests per minute (RPM) and tokens per minute (TPM). Your burst should be sized against the per-minute numbers, while the month's accumulated cost is what the spend limit governs.